Overnight, a snow-removal contractor's Java dispatcher sends customer texts to `claude-opus-5-6` along with a JSON schema assembled at runtime. The call succeeds, but the developer has no Java class to map the answer onto and wants to read it as a generic tree.

With structured outputs on the Claude API, the response follows the schema, and the JSON arrives in a text content block. Using the Claude Java SDK, the developer streams the content blocks, flattens them to their text blocks, takes the first and reads it as a `String`. Jackson's `ObjectMapper` then parses that string into a `JsonNode`. Both classes come from `com.fasterxml.jackson.databind`.

```java
import com.fasterxml.jackson.databind.JsonNode;
import com.fasterxml.jackson.databind.ObjectMapper;

String json = client.messages().create(createParams).content().stream()
    .flatMap(contentBlock -> contentBlock.text().stream())
    .findFirst()
    .orElseThrow()
    .text();

JsonNode job = new ObjectMapper().readTree(json);
IO.println(job);
```

Here `client` is an `AnthropicClient`, and `createParams` is the `MessageCreateParams` that carries the raw schema in its output config.